An `agent.message` preview in Claude Managed Agents (beta) is the text a client accumulates from `event_delta` events while the model is generating. It can be shorter than the real response. Under load the server might shed deltas for an event, which leaves the client with a contiguous prefix of the text and no further deltas for that event. The buffered `agent.message` still arrives complete. Replace the preview with it, and never use the accumulated text as final output.